**Passing data safely out of Zoom Video SDK for Windows callbacks**

To move data from a callback to the UI thread, a Zoom Video SDK for Windows application should use a thread-safe queue, and anything shared between the callback and other code should be guarded with a mutex. Callback bodies should also avoid heavy work and should not call `cleanup()`. These precautions, listed by the Zoom plugin's video-sdk/windows skill, share one reason: the main thread does not run the callbacks, SDK threads do.